An operations engineer at a recruiting firm wants each new recruiter to get a Zoom account and a first call on the calendar without anyone doing it by hand. She isn't sure whether that takes one step or several.

The Zoom plugin for Claude, found under `partner-built/zoom-plugin` in the `anthropics/knowledge-work-plugins` GitHub repository, includes a use-case guide for this job, titled "User and Meeting Creation Chain". It describes a common provisioning pattern in three parts. First the new Zoom user is created through the REST API, then the code waits for the user to be activated, and finally a meeting is created for that user.

The guide says the pattern requires understanding user states and proper sequencing. For her script, that means knowing whether the new account is still pending or already active, and placing the meeting request after activation.